**My Lambda function is slow on its first call and I'm also trying to hook it up to a Kinesis stream. Which part of Claude's AWS Serverless plugin deals with that?**

Both jobs belong to the core AWS Lambda skill, one of three skills in the AWS Serverless plugin from the Claude marketplace. It covers full-lifecycle serverless development, beginning with initializing projects. Configuring event sources is part of it, and the listing names DynamoDB, SQS, Kinesis and Kafka, so your stream is included. For the slow first call, the skill covers cold-start mitigation and performance tuning. It also covers observability with CloudWatch and X-Ray. One of the listing's example prompts fits your case: "Help me debug cold starts in my Lambda function".